**Before and after: how work at Deepgram changed with Claude**

Deepgram builds real-time speech models and rebuilt its engineering on Claude. Anthropic's case study of the company reports several contrasts between the older way of working and the newer one.

| Area | Before | After |
|---|---|---|
| Onboarding new hires, company-wide | Weeks | Hours and days |
| Customer incident triage | Multi-day back-and-forth | Verified root causes in minutes |
| Engineers' main work | Writing code | Defining behavior and reviewing results |

The last row follows from a change in what limits output. Once generating code was cheap, the case study says, the constraint moved to validation, meaning the checking of results. Deepgram's answer was to write more tests, not fewer.

Tool building also reached people outside engineering. The study reports non-engineers standing up tools, from ops reconciliations to MVP (minimum viable product) apps in days, and it says that recruiting turned to Claude Code to deal with its applicant surge.

Human accountability stayed in place: every production change at Deepgram carries human sign-off, and every deliverable has one responsible human. Kris Efland, Deepgram's VP of Engineering, kept that condition in his prediction of what comes next. "The future is agents driving not just code authoring but infrastructure, deployment, testing, and support triage," he said, "with humans in the loop to defend product integrity as non-negotiable."